**Q: My dotfiles still export `CLAUDE_CODE_OPUS_4_6_FAST_MODE_OVERRIDE`. Is that how I keep fast mode on Opus 4.6 in Claude Code?**

Not anymore. That environment variable was removed in Claude Code v2.1.160 and is now a no-op, which means Claude Code does nothing with it whatever value you give it. Its old job was to pin fast mode to Claude Opus 4.6 instead of the current default. There is nothing left for it to pin, because Opus 4.6 no longer supports fast mode. You can delete the `export` line from your shell profile, or the entry under `env` in `settings.json` if you put it there.